A workflow run in Claude Managed Agents (beta) executes a program that the session's agent wrote, and its agents work in session threads that the server creates. The run can create more than one thread for the same piece of work. As a result, a tool may be called again for work it has already handled, so make the tools that your agents call safe to call twice.